**Why was this session never reviewed?**

*One of our agent sessions did something dubious, yet risk detection has nothing on it. I thought each check scans everything on the self-hosted Claude Managed Agents server.*

A check doesn't scan everything. Compare your session with these bounds:

- **Agent:** only sessions of the agents selected for risk detection are covered. Selecting agents requires the `admin` role.
- **Age:** a check looks at sessions from the last 28 days, so anything older is out of range.
- **Size:** very large sessions are skipped.

Risk detection also has a spend limit of $2,000 USD a day, measured at list prices.

Start with the agent selection. If that agent was left out, none of its sessions were covered, whatever they contained.